**Was that note new, or did it replace something?**

A screenwriting app has Claude save scene drafts in a working folder. Writers want a "new" badge on fresh drafts and a different badge when a draft landed on an existing name. The developer's plan is to list the folder before and after every turn.

No listing is needed with the Claude API's code execution tool. Claude writes files through the `text_editor_code_execution` sub-tool, using input such as:

```json
{"command": "create", "path": "new_file.txt", "file_text": "Hello, World!"}
```

The result block, `text_editor_code_execution_tool_result`, holds:

```json
{"type": "text_editor_code_execution_create_result", "is_file_update": false}
```

The `is_file_update` field reports whether the file already existed, so `false` earns the "new" badge. The file name comes from `path` in the `server_tool_use` call, found by matching its `id` to the result's `tool_use_id`.